**Saving a file or inline text into a claude.ai Project**

A file inside the session's working directory can become a doc in the attached claude.ai Project by naming it in `local_path`; inline text goes in `content` instead. Exactly one of the two is supplied, never both. The doc at `path` is created, or replaced if one is already there. When the result is the deliverable the user needs to see, `present_to_user: true` flags it. In the TypeScript Agent SDK, this operation is the `project_write` method of the `Projects` tool.

```json
{ "method": "project_write", "path": "spec.md", "local_path": "docs/spec.md" }
```